Audit log export, the claude.ai feature that gives owners and primary owners a file of organization events, carries three restrictions. The lookback window is capped. The only output is a CSV download. Chat, file, and project content is out of reach. These limits leave it significantly narrower than Anthropic's Compliance API, so ongoing programmatic use should be standardized on the Compliance API, which can retrieve that content for Claude Enterprise organizations.